Conflicting values inside one database URL stop a self-hosted Claude Managed Agents server from starting after an upgrade, no matter which release came before. A string might name one port next to the host and a different port after the `?`, for example. The same check covers the user, password, host and database. Resolve such a conflict by removing the value from the main part of the URL and retaining the one in the query, the portion following the `?`.